An operations manager at a catering company keeps explaining the same working methods to Claude and would like a plain guide to teaching them. He also wonders whether he could build something reusable just by talking it through.

The feature he needs is Skills: packages of instructions, executable code and resources that give Claude specialized capabilities. The README of the Claude Skills Cookbook, in Anthropic's `anthropics/claude-cookbooks` GitHub repository, points to two Claude support articles on Skills.

His first question matches "Teach Claude your way of working using Skills," described as a user guide for working with Skills:

https://support.claude.com/en/articles/12580051-teach-claude-your-way-of-working-using-skills

His second matches "How to create a skill with Claude through conversation," described as an interactive skill creation guide:

https://support.claude.com/en/articles/12599426-how-to-create-a-skill-with-claude-through-conversation

The README lists both under "Support Articles" in its Resources section, separately from its documentation links.